**Turning off inline comment classification**

A workflow author can switch off the check in which Claude Code Action sorts buffered inline comments into real review feedback and test or probe comments. That check normally applies when `mcp__github_inline_comment__create_inline_comment` is called with no `confirmed: true`, and it exists to keep subagent test comments away from pull requests. To disable it entirely, set this on the action:

```yaml
classify_inline_comments: 'false'
```